**Adding people and bots to Anthropic workspaces is click-by-click work for me today. Which Terraform types would let me put that under code review?**

Four organization types in the beta `anthropics/anthropic` provider cover it. `anthropic_workspace` defines a workspace and `anthropic_workspace_member` defines who belongs to it. `anthropic_service_account` defines a service account, and `anthropic_workspace_service_account` adds that account to a workspace.

The organization group also includes `anthropic_federation_issuer`, `anthropic_federation_rule`, `anthropic_federation_rule_workspace` and `anthropic_external_key`.

All of these need an organization-level credential. An Admin API key reaches only workspaces, workspace members and external keys among these types. Service account and federation resources need a login or federation profile with `org:admin`; a profile without that scope can't see them, and the plan stops with an error.